**Retrying and deleting the block both failed. Why?**

*Claude API, Claude Opus 5.5: 400, thinking block "bound to a different conversation". My retry loop never gets through. The message says "Remove the block", so I deleted that one. Shouldn't that do it?*

Neither approach fixes it. The error comes from the prefix check of preserved thinking, which rejects a thinking block when the content before it has changed. An identical retry resends the same history, and whatever your code altered is still in it, so the retry has no way to succeed.

Deleting just the named block is insufficient too, despite the wording of the message. To get moving, set `thinking.block_binding.prefix_mismatch_behavior` to `"drop_block"` with the beta header `anthropic-beta: thinking-binding-controls-2026-08-01`. Afterward, make your code append-only so that it stops editing earlier content.